Dmitri, a help desk technician, gets a ticket from an engineer who says two things vanished from the Claude desktop app after it was switched to the company's proxy. The list of places to run a session no longer includes Anthropic's cloud, and the engineer can't pair a live session with a claude.ai account anymore.

Both changes are expected. The company's proxy is an LLM gateway, and the desktop app reads its routing from the third-party inference configuration. While that gateway configuration is active, the environment selector doesn't offer Anthropic-hosted cloud environments. Remote Control, the feature that pairs a live session with the user's account, is unavailable as well. Dmitri can reply that this is how the desktop app behaves with a gateway configuration, so neither missing item signals a fault in the engineer's installation.